After installing Anthropic's Python SDK, an engineer at a wedding-venue marketplace looks for the part that launches a browser so Claude can check availability calendars on venue websites. He is unsure which pieces he must bring and which he gets.

With the browser and computer toolsets, in beta in the Python and TypeScript SDKs, the work is split. The developer supplies the driver, which is the component that operates the browser or desktop. It can come from a provider, or you can write it with a browser automation library such as Playwright.

The agentic loop is something he can hand off, because the SDK's tool runner can run it. In Python that is `client.beta.messages.tool_runner`, and in TypeScript it is `client.beta.messages.toolRunner`. He passes his driver instance in `tools` and iterates over the messages that the runner produces.